Lab-equipment booking agents at a university run on a self-hosted Claude Managed Agents server in Azure Kubernetes Service, and the team wants the pods to sign in to the cloud provider as themselves. The server chart passes no AWS, Google Cloud, or Azure variables, so workload identity is the way to get a cloud credential to the server.

The setup is short. Create a Kubernetes service account that carries your cloud's workload identity annotation; the chart's `values.yaml` names the annotation. Then set `server.serviceAccountName` to that account's name.

Those two steps apply on any cloud. Azure Kubernetes Service needs one more: set `server.azureWorkloadIdentity` to `true`. Since the university's cluster is on Azure Kubernetes Service, its values carry both settings.